Reading level and no jargon are the plain-language standards that CLAUDE.md sets for client writing in Anthropic's legal-clinic plugin for law school clinics, part of the claude-for-legal repository on GitHub. Those standards carried over when the `plain-language-letters` skill was split and deprecated in the v2 rebuild. Whether a student is sending routine correspondence or a substantive status update, the standards are applied by the skill in use, `/client-letter` for the former and `/status client` for the latter.